**Q: My Claude Code mod has always set its Desktop app background with `$.ui.backdrop({ id: 'your-backdrop' })`. Is that still the way to do it?**

Not from v2.1.319 on. Claude Code v2.1.319 removed `$.ui.backdrop` and replaced it with `$.theme.set` and `$.theme.clear`. Change the call that set the backdrop, the drawing behind the conversation in the Desktop app's Code tab, to `$.theme.set`. Change `$.ui.backdrop(undefined)` to `$.theme.clear()`:

```javascript
// Replaces $.ui.backdrop({ id: 'your-backdrop' }), v2.1.323 or later form
await $.theme.set({ backdrop: { scene: 'your-backdrop' } })

// Replaces $.ui.backdrop(undefined)
await $.theme.clear()
```

Before v2.1.323, write `id` in place of `scene`. Be careful with `$.theme.clear()`: it removes any mod's backdrop, not only yours, so call it only when the user asks for it.